**My personal skills vanish when I connect over SSH**

I keep several skills in `~/.claude/skills/` on my laptop. They work in local sessions in the Claude Desktop Code tab, but an SSH session to my dev box doesn't show any of them. I assumed the app carried them along. Is this a bug?

**Answer:** That is the expected behavior. The path is the same in both cases, but the machine differs. A local session loads your personal skills from `~/.claude/skills/` on your own computer. An SSH session reads `~/.claude/skills/` from the home directory on the remote host and does not read the copy on your laptop. For your SSH session to see a personal skill, it has to be in `~/.claude/skills/` on the dev box.